**Tracking artifact views in the compliance feed**

*Can I see when a Claude artifact was opened, and which version the person got?*

Yes. The compliance activity feed, `GET /v1/compliance/activities` in the Claude API, records a `claude_artifact_viewed` activity when an artifact is viewed. The activity carries `claude_artifact_id`, which identifies the artifact, and an `actor` for who viewed it. The version served to the user is in `claude_artifact_version_id`, but only when it is known. That field is optional and can be null, so code that reads the feed should not assume that every view has a version attached. To retrieve only these events, pass `claude_artifact_viewed` in the `activity_types[]` query parameter.